Which model a Claude Managed Agents agent (beta) runs on is recorded on the agent object when it is created, together with its name, MCP servers and tools. Ruby code can write that choice as a Symbol, with a colon in front of the quoted model name. To build an agent on `claude-opus-5-6`, pass `model: :"claude-opus-5-6"` to `client.beta.agents.create`.

```ruby
agent = client.beta.agents.create(
  model: :"claude-opus-5-6",
  name: "Issue Triage",
  mcp_servers: [
    {type: "url", name: "github", url: "https://api.githubcopilot.com/mcp/"}
  ],
  tools: [
    {type: "mcp_toolset", mcp_server_name: "github"}
  ]
)
```